Repeating `cma-server-admin login` each time a token expires is what developers do on a self-hosted Claude Managed Agents server unless the administrator arranges renewal. The alternative has the `ant` CLI renew the token. It takes one more value in `login_scopes`, the list of scopes in the identity provider's entry under `auth.issuers` in the settings file, and that value is `offline_access`.